**New to evals. What does it actually take for a faster Claude API configuration to "pass" on quality? Is an average above my threshold enough?**

Passing is whatever test you wrote down before comparing. In a measured latency search, which weighs many latency changes on an eval, the threshold is called the quality bar. It is either the one you chose or the default, and the rule states it with its number. An example test is that the lower end of the interval over tasks is at or above the bar. Under that test, a point estimate above the bar is not sufficient if the interval's lower end falls below it.

The bar has one role: it decides what is kept. It never decides what is tested.